A genealogy agent searches parish records for minutes at a time, and its timeline view should list only status notes such as which archive is being checked. The developer tried regular expressions to separate those notes from reasoning summaries, with poor results.

The trouble comes from `thinking.display` set to `"summarized"` in the Messages API. That value needs no beta header and puts summary text in both reasoning blocks and progress update blocks, with nothing that tells one from the other.

`"updates"` makes the separation: reasoning blocks are empty, and progress update blocks hold summary text. It is in beta, so send the beta header `thinking-display-updates-2026-08-18` along with:

```json
"thinking": {"type": "adaptive", "display": "updates"}
```

The timeline can then show whichever thinking blocks contain text.